The iteration protocol in the Meta-Framework of the scientific-problem-selection skill, part of Anthropic's Bio-Research plugin, describes how to handle a major revision. The researcher pauses and acknowledges that the process is working, since it caught a problem, then returns to the indicated skill, usually Skill 1 (ideation) or Skill 2 (risk assessment). What was learned is brought forward, so the work does not start from scratch. The revised idea runs through the workflow again, which is faster the second time. The protocol accepts multiple iterations as better than years on the wrong project.